**Q: Suppose one of our Claude API keys gets out and nobody notices for a while. Can we limit the damage ahead of time?**

Yes, in both time and place. To cap how long a leaked Developer API key remains usable, give it an expiration. You pick this when creating the key in the Claude Console and can't change it later; the presets are 3 hours, 1 day, 7 days and 30 days, and a custom date and time is also available. Once the key expires, requests made with it return a 401 `authentication_error`. To restrict where a leaked key works, turn on IP allowlisting, a feature that is in beta.